A session with two memory stores attached gets two separate directories in a self-hosted Claude Managed Agents sandbox (beta). Each one sits under `/mnt/memory/` and contains a local copy of a single store; `/mnt/memory/user-preferences/` is a typical example. To learn the exact location, read the session's memory store resource from the API. The full path is in its `mount_path` field, which Java and PHP call `mountPath` and which C# and Go call `MountPath`.